**We moved to an SMTP relay without authentication, so I deleted `username` from our self-hosted Claude Managed Agents settings file. The old password variable is still in the environment. Harmless leftover, right?**

Remove it. `mail.username` and `mail.password` work as a pair: set both, or set neither. A password with no username leaves the server unable to send email, and so does a username with no password. In some cases a half-configured pair also keeps the server from starting.

For a relay that needs no sign-in, the correct state is no `username` in the settings file and no `CMA_MAIL__PASSWORD` in the environment. On Docker Compose, delete that line from `.env` and restart the server. Then send a test message with the `check-mail` command to see whether the relay accepts it.